The new version of Claude projects, in public beta on Team and Enterprise plans, is subject to spend limits and admin model settings. Billing depends on where the project was created: a project created from the Chat tab is billed as Cowork, and one created from the Code tab is billed as Claude Code. Prices don't change on either plan.